The context window of a Claude model on Amazon Bedrock's `bedrock-runtime` endpoint is measured in tokens and comes in two sizes. Claude 4.6 and later models have 1M tokens. Four earlier models have 200k tokens: Claude Opus 4.5, Claude Opus 4.1, Claude Sonnet 4.5 and Claude Haiku 4.5. Bedrock's 20 MB payload limit is a separate constraint on the same requests.